After half an hour in autocomplete, a Java developer at a theater box office still cannot find a Google-specific client class. Colleagues on Python use `AnthropicGoogleCloud`, and the developer expected a twin for the service that drafts show descriptions with Claude.

Java works differently. For Claude Models on Google Cloud (Anthropic managed), the Anthropic-operated API reached through a Google Cloud project, the code passes a backend object to the client builder:

```java
var client = AnthropicOkHttpClient.builder()
    .backend(GoogleCloudBackend.fromEnv())
    .build();
```

`GoogleCloudBackend` lives in the package `com.anthropic.googlecloud.backends`. The build needs two artifacts, `com.anthropic:anthropic-java` and `com.anthropic:anthropic-java-google-cloud`. Both must be at the same version, and that version should be the latest, so the developer should bump them together. The Java client for this platform is in beta.